**Refusing a tool call requires a message (TypeScript Agent SDK)**

A refusal returned from the `canUseTool` callback in the TypeScript Agent SDK must include text: `message` is mandatory alongside `behavior: "deny"`, so `{ behavior: "deny" }` alone does not match the type. Three fields are optional on a refusal, namely `interrupt` (a boolean), `toolUseID` and `decisionClassification`. An object built this way is the deny branch of the `PermissionResult` union, the SDK's type for the result of a permission check.

```typescript
canUseTool: async (toolName) => ({
  behavior: "deny",
  message: `${toolName} was not approved.`
})
```